**Questions and Answers: Reports and Meeting Notes in the Orion Plugin for Claude**

*What does the plugin connect?*
The Orion plugin connects Claude to Orion Connect, which is Orion's portfolio accounting solution, and to Redtail, which is Orion's CRM.

*What happens when a user asks Claude to review a report?*
Orion describes report review as pointing Claude at a report. The user then gets the report's notable activity called out, together with talking points for the next client or team conversation.

*Which Orion Connect tools have "report" in their names?*
Three do: `orion_connect_list_reports`, `orion_connect_get_report_parameters` and `orion_connect_generate_report_rb3`.

*What are the other Orion Connect tools?*
Six more are listed. Three of them mention households: `orion_connect_search_households`, `orion_connect_get_household_address` and `orion_connect_list_household_accounts`. The remaining three are `orion_connect_search_accounts`, `orion_connect_lookup_account_owner` and `orion_connect_get_current_value`.

*Does the plugin work with meeting notes as well as reports?*
Yes. Capturing follow-ups is a separate use, in which meeting notes become a clean summary that identifies action items, the owner of each, and next steps. Orion says this keeps anything from being lost between the conversation and the CRM.

*How do the two uses differ?*
Report review takes a report and yields notable activity and talking points for a conversation still to come. Follow-up capture takes the notes from a meeting that has already happened and yields a summary of what needs to be done and by whom.